Organization settings are where a Claude Enterprise customer can accept a business associate agreement (BAA) and turn on a HIPAA-ready configuration, provided that the organization is eligible. Whether the plan was bought online through self-serve or arranged with Anthropic's Sales team, this option is offered. The Enterprise plan's name for the capability is HIPAA-readiness.